A fresh API key has just been exported on the build box of a hiking-trail recommender, and the developer wants proof that it reaches Claude. Creating a project and installing an SDK for one test feels excessive, and so does hand-writing JSON for `curl`.

Two Anthropic CLI (`ant`) commands cover it. The first lists models; the second sends a message to `claude-opus-5-6`:

```sh
ant models list
ant messages create --model claude-opus-5-6 --max-tokens 1024 --message '{role: user, content: "Hello"}'
```

The `--message` value uses relaxed YAML with unquoted keys, and strict JSON is accepted as well. `ant` picks up `ANTHROPIC_API_KEY` as its first choice of credential. At a terminal, `ant models list` opens the interactive `explore` view unless a format is given, so `--format json` is the addition for printed text.